**Tuning web tools beyond which sites they visit**

Two needs have nothing to do with domains: making search results fit a region, and keeping a long page from filling the context. An agent in Claude Managed Agents (beta header `managed-agents-2026-04-01`) handles the region on its `web_search` config and the size on its `web_fetch` config. For a US location in the Los Angeles time zone, use `user_location`. For a 50,000-token ceiling on fetched content, use `max_content_tokens`. The Python entries look like this:

```python
{"name": "web_search", "user_location": {"type": "approximate", "country": "US", "timezone": "America/Los_Angeles"}}
{"name": "web_fetch", "max_content_tokens": 50_000}
```